A developer building a warehouse inventory assistant wants to limit the effort behind each question from a manager. One question, "Why is aisle four short on stock?", triggers several API calls as Claude queries a database, reads the result and queries again. She is unsure whether to size a token allowance per call or per question.

With a task budget, she sizes it per question. This Claude Platform beta feature (header `task-budgets-2026-03-13`), supported on models such as `claude-sonnet-5-5`, gives Claude an advisory token allowance for one agentic turn, also called an agentic loop. A turn is everything Claude does in response to one user message that carries no tool results, and it can span several requests.

The `total` in `output_config.task_budget` should therefore cover the thinking, tool calls, tool results and output of all the requests that answer the aisle four question.